**Reference card: `prefix_mismatch_behavior` after threshold compaction**

*Where it comes up.* Threshold compaction is a beta Messages API feature (beta header `compact-2026-01-12`) that replaces older context with a summary held in a `compaction` block. An application may place its latest turns after that block. Thinking blocks in those turns were generated while Claude could see the entire history. On models with preserved thinking, they no longer pass the prefix check once the summary has taken the history's place, and the failed check can lead to a 400 error.

*What the option does.* It tells the API to discard those mismatched thinking blocks. The alternative is for the application to strip `thinking` and `redacted_thinking` blocks out of the assistant turn before sending it.

| Item | Value |
|---|---|
| Location | Thinking block binding settings |
| Value | `"drop_block"` |
| Beta header | `thinking-binding-controls-2026-08-01` |
| General spelling | `prefix_mismatch_behavior` |
| Java, PHP | `prefixMismatchBehavior` |
| C#, Go | `PrefixMismatchBehavior` |

*Model exception.* Claude Sonnet 5.5 and Claude Haiku 5.5 honor this route only when the request carries `thinking: {"type": "adaptive"}`.

| Request on Claude Sonnet 5.5 or Claude Haiku 5.5 | Who can remove the old blocks |
|---|---|
| `thinking: {"type": "adaptive"}` | The API (option plus header), or application code |
| Any other thinking setting | Application code only |

Setting the value is half of the job, since the binding-controls header has to be sent with it.